**The "How members connect" dropdown**

"How members connect" is a dropdown on the Connectors tab of a Claude Enterprise custom role, under Organization settings > Roles. It determines how the role's members authenticate to connectors and offers three options. With "Individually," members sign in to each connector using their own account. With "Managed authorization (beta)," they connect automatically through the organization's identity provider and don't sign in themselves. "Set per connector" lets the admin choose Individually or Managed authorization separately for each connector in place of one setting for all of them.